Concert venues use a ticketing chatbot, and each venue pays for its own Claude usage. The security reviewer won't sign off until she sees one venue's credential fail when it is misused.

The product uses Linked billing, part of Claude Platform OAuth (a Beta Service), where every linked customer has an OAuth access token that can bill only that customer. A connection record ties each customer's Claude organization to one of your user profiles. Two deliberate failures show the token's limits:

1. Using venue A's access token, send a request that names venue B's user profile. The expected answer is `400 invalid_request_error`.
2. Refresh venue A's tokens, wait a few minutes, and send a request with the access token from before the refresh. The expected answer is `401 authentication_error`.

The wait in the second test matters, because the earlier access token stops working within a few minutes of the refresh.